A grant writer named Chloe made a skill that guides Claude through drafting funding proposals. She opens the developer portal at claude.ai/directory/manage on her Pro account, selects **Submit new**, and finds just two choices, neither of which says "skill".

Nothing is missing from her screen. A listing in Anthropic's directory, the catalog people browse inside Claude, is either a plugin bundle or an MCP connector, and skills have no submission type of their own. The way to publish one is to put it in a plugin bundle. A bundle is a plugin folder that can hold skills, commands, agents, hooks and MCP server references in any combination. Chloe places her skill in a plugin folder in a GitHub repository, chooses **Plugin bundle**, and works through the plugin checklist. The repository has to be public before her listing goes live.